# Design note: Compliance API 503s that a tight retry loop cannot fix

Our Compliance API worker exports local sessions, which run on users' machines, and deletes projects and files in the new projects experience. Backoff suits most 503 responses. Three cases need a different path.

**An unusable encryption key.** For organizations with customer-managed encryption keys, the local session messages endpoint returns "Captured content is temporarily unavailable" on every page whose content the key cannot decrypt. A disabled, revoked, destroyed or unreachable key triggers it, and it continues for as long as the key stays unusable. The worker therefore tracks failures by organization. Once the error keeps recurring for such an organization, transcript walks there halt and an operator checks the key in the key management service. The halt is narrow, because transcripts in other linked organizations and session metadata everywhere remain available.

**A listing blocked by retention overrides.** When the local session list endpoint cannot evaluate retention overrides, the worker narrows its `created_at` window until the call succeeds and queues the omitted range as a separate export for a later run. The alternative is a later restart with no `page` parameter. We rejected storing the list token for resumption. A token past 24 hours is still accepted, yet it is re-evaluated against the current retention boundary, which can cause a parked walk to skip sessions.

**An unknown data location.** `DELETE /v1/compliance/apps/projects/{project_id}` on a project in the new projects experience, and `DELETE /v1/compliance/apps/chats/files/{claude_file_id}` on one of its files, can return a 503 whose `error.details.error_code` is `organization_data_location_unknown`. The body reads "Anthropic cannot establish where an organization's data is stored, so nothing was deleted." Its `x-should-retry` header is always `false`, so the worker never resends that request.